**I updated a Managed Agents vault credential with only `"header": true`, expecting that to switch body injection off. Did it?**

No. In Claude Managed Agents (beta), an update to `injection_location`, the setting for where the real secret gets inserted into outgoing requests, changes only the fields you send. If `body` was enabled before, it is still enabled. That is likely if the create request omitted the object, because omitting it enables both locations.

Spell out both fields on create and on update:

```json
{"header": true, "body": false}
```

Confirm first that the service reads the key from a header, since one that expects it in the body would reject the placeholder. Java and PHP call the setting `injectionLocation`, and C# and Go call it `InjectionLocation`.